**Sending hook events to a logger in the background with the Agent SDK**

To log events from a Claude Agent SDK hook without delaying the agent, launch your own logging function, leave it unawaited, and return an async output right away. That output is for side effects only and cannot alter the operation. TypeScript calls the function with a `.catch`:

```typescript
sendToLoggingService(input).catch(console.error);
return { async: true, asyncTimeout: 30000 };
```

Python wraps it in a task:

```python
asyncio.create_task(send_to_logging_service(input_data))
return {"async_": True, "asyncTimeout": 30000}
```

The 30000 is in milliseconds, meaning 30 seconds for the background work, and it is set through the optional `asyncTimeout` field.